**Existing tunnel, existing connectors, brand-new install. I figured I'd re-add the connectors and run one quick test. Correct?**

Both halves need adjusting. When you deploy another install of an existing Claude Enterprise MCP tunnel, skip every MCP server that already has a connector, since each server needs only one. A single test may also fall short, because the evidence has to come from the new install's own log. Have a member ask Claude to use one of a connector's tools, read the log of this install's `mcp-proxy` (the tunnel stack's proxy) within 2 minutes, and repeat until it shows `request completed` with status `200` or `202`. A success logged by a different install doesn't complete the test for this one.